The tabular-review skill in Anthropic's corporate-legal plugin colors cells in its Google Sheets `Review` grid by state. Cells marked `answered` keep the default fill, `unclear` or `needs_review` cells are light yellow, and `not_present` cells are light gray. The fill is applied with `repeatCell` and `userEnteredFormat.backgroundColor` in `batchUpdate`. After each group comes a `Verified` column, blank by default, whose `✓ | ✗ | ?` dropdown is set through `setDataValidation`.